Response-handling code from the Claude Opus 4.1 era, or older, has two gaps to close before it runs against Claude Fable 5.2. First, a tool handler that tests a string parameter for equality should tolerate a newline at the end of the string. Second, the logic that branches on how a response finished needs cases for the stop reasons `model_context_window_exceeded` and `refusal`.